For AWS users, fine-grained tool streaming has the status Available in the Messages API on Claude Platform on AWS, on Amazon Bedrock, and on Amazon Bedrock (bedrock-runtime). All models are included on each of the three. The feature hands the client a tool's input fragment by fragment as Claude generates it, with the server neither buffering nor validating the JSON. A response that ends with the stop reason `max_tokens` can leave a parameter cut off midway, so the parse needs a guard.